Keeping agents easy to reason about and easy to track, particularly when something is off, was why Anthropic sales rep Shahboz Ibragimov gave each of his agents a single job. Since they do most of their work in Japanese, he chose Japanese names: Furiwake, Sabaki, Henji, Shoudan and Nokori each run on a schedule, and a sixth agent serves as coordinator. His October 2026 article calls this Claude Managed Agents fleet the Nakama, which he translates as "the crew" or, more literally, the companions you work with.